Four configuration fields and four annotation hints must be in order on every tool before a v1 TypeScript MCP server is finalized. The fields are `title`, `description`, `inputSchema` and `annotations`, supplied through `registerTool`. The hints inside `annotations` are `readOnlyHint`, `destructiveHint`, `idempotentHint` and `openWorldHint`, each set correctly for the tool. Along with implementing the most important and valuable tools, these checks belong to "Implementation Quality" in the Node/TypeScript guide of Anthropic's mcp-builder skill, meant for projects already on SDK v1.

```typescript
// values from the guide's user search tool
annotations: {
  readOnlyHint: true,
  destructiveHint: false,
  idempotentHint: true,
  openWorldHint: true
}
```